A bike-share operator connected its dock-availability tools to Claude a while ago, and a new hire has inherited the setup. He wants to run it from a second machine, but nobody remembers which generation of the connection the team originally created, and the steps he found mention tokens he can't locate.

He should open the MCP tunnel's page in claude.ai. A research preview tunnel shows a **Beta** badge or **Beta token** on that page, or it has no **Connect tokens** section. Any of those signs is enough. If the tunnel is a research preview one, he reads the guidance titled Upgrading from research preview first, before serving the tunnel from several installs in Claude Enterprise. An install here means one copy of the tunnel stack on its own cluster or host.